"What should I be thinking about besides my next experiment?" a new graduate student asks his lab head. She wants an answer he can remember.

The Decision Tree Navigation skill in Anthropic's bio-research plugin sorts a researcher's thinking into four altitude levels, each with a wider view than the last:

- **Level 1 (Ground Level):** doing the work, troubleshooting and optimizing.
- **Level 2 (Strategic Altitude):** What did we learn? What should we do next?
- **Level 3 (Field Altitude):** How does this fit in the broader landscape?
- **Level 4 (Career Altitude):** Is this the right use of my finite time?

Projects rarely unfold linearly and need frequent course correction, which is why the skill has researchers leave the ground level on purpose. The student's next experiment belongs to Level 1, and the other three levels supply the questions he was asking for.